The least-effort way to enable prompt caching in the Claude API is to let the breakpoint land on the last cacheable block automatically. No individual system, tool or message block has to be marked by hand. A developer gets this behavior by passing `cache_control`, for example `{"type": "ephemeral"}`, at the top level of the `messages.create()` call. It suits cases without a need for fine-grained control over where the cached prefix ends; otherwise the marker goes on a specific content block.